**The `work_secret` argument to `handle_item()`**

`work_secret` is an argument to `handle_item()` in the Python SDK that hands a worker the secret of a claimed work item, the credential Anthropic issues for that session in self-hosted Claude Managed Agents (beta). It is an alternative to setting `ANTHROPIC_WORK_SECRET` in the sandbox's environment, available to code that claims work with the SDK poller. The TypeScript SDK spells it `workSecret` on `handleItem()`, and the Go SDK spells it `WorkSecret` on `HandleItem()`. Never log the value.